A Zoom Meeting SDK bot that exits cleanly shuts down its media work before it leaves. The Zoom plugin's meeting-bots guide (anthropics/knowledge-work-plugins repository) puts `unSubscribe()` first, ending raw data subscriptions, and `StopRawRecording()` second, for a recording that is active. Only then comes `Leave(LEAVE_MEETING)`, after which the bot waits until `onMeetingStatusChanged` reports `MEETING_STATUS_ENDED`. The guide collects these steps in a method named `Bot::leaveMeeting()`.

```cpp
// Stop raw data subscriptions
GetAudioRawdataHelper()->unSubscribe();

// Stop recording if active
auto recCtl = m_meetingService->GetMeetingRecordingController();
recCtl->StopRawRecording();

// Leave meeting
m_meetingService->Leave(LEAVE_MEETING);
```